**Free and Paid Use of Copy Any Design, Compared**

WeInc's Copy Any Design plugin, found in the Claude marketplace, produces a live website for a user in the design of a site that the user likes, filled with the user's own name and words. WeInc divides what the plugin offers into a free part and a part that belongs to a paid WeInc plan.

| Item | Cost according to WeInc |
|---|---|
| Creating the required WeInc account | Free |
| Making the copy of the design | Free |
| Publishing the copy on its weinc.app address | Free |
| Using your own domain | Part of a paid WeInc plan |
| Removing the WeInc badge | Part of a paid WeInc plan |

An account is required to use the plugin at all. A user without one can create it at no charge when Claude prompts for sign-in.

A person content with a weinc.app address, and with the WeInc badge remaining, can make a site and put it live without paying. Someone who wants the site on a domain of their own, or who wants the badge removed, needs a paid plan for those two things.

Claude can carry out both kinds of step with the plugin: it can publish to the free weinc.app address and it can connect the user's domain. WeInc's listing says that nothing made with Copy Any Design goes public until the user says yes.